Five testing jobs are each covered by their own skill: setting up tests for an app (`scaffold-agent-tests`), writing end-to-end tests (`kane-write-e2e`), running them (`run-kane-tests`), triaging failures (`kane-failure-triage`) and writing the testing section of a pull request description (`kane-pr-evidence`). Together, these five skills are what the Claude marketplace lists as included in the Kane CLI Agent Tests plugin.